**Q: I'm new to Anthropic's Pitch Agent plugin. When it gets a blank pitch deck template, is it supposed to start filling in slides right away?**

It is supposed to study the template first. The Content Mapping Reference, a file in the plugin's pitch-deck skill in the `anthropics/financial-services` repository, says: "Before populating any template, analyze its structure." It lays out that analysis in three steps. Step 1 is to identify all content areas, meaning the places on each slide where titles, tables, charts and other material go. Step 2 is to note the template's conventions, such as its colors, fonts and bullet styles. Step 3 is to identify instruction versus output areas, separating the guidance a template carries from the spaces meant for the actual content. Populating the slides comes only after this analysis.